**Our startup script primes Claude's prompt cache. How do we keep it in step with live adaptive-thinking calls?**

Define `thinking` and `effort` once and let both code paths read them. A pre-warm is a `max_tokens: 0` request that writes the cache at your `cache_control` breakpoint, and for adaptive-thinking traffic it needs the same two values as the real requests. In the Python SDK:

```python
THINKING = {"type": "adaptive"}
OUTPUT_CONFIG = {"effort": "high"}  # whatever live requests send

client.messages.create(
    model="claude-opus-5-6",
    max_tokens=0,
    thinking=THINKING,
    output_config=OUTPUT_CONFIG,
    system=[{
        "type": "text",
        "text": SYSTEM_PROMPT,
        "cache_control": {"type": "ephemeral"},
    }],
    messages=[{"role": "user", "content": "warmup"}],
)
```

Treat `"high"` as an example; substitute your own effort value. The Claude API renders both settings into the prompt, so a mismatch can leave you with an entry that live calls never read. Keep the breakpoint on the shared system block, not on the placeholder message.